# Worked example: why a logging callback missed some tool calls

A developer runs a CI job with the TypeScript Agent SDK and logs tool calls inside `canUseTool`, the custom permission callback. The log shows fewer calls than the agent made. Tracing the configuration explains the gap.

**Step 1: which files load.** The job omits `settingSources`, so `query()` reads user, project and local settings. For most settings that appear in several files, `.claude/settings.local.json` outranks `.claude/settings.json`, which in turn outranks `~/.claude/settings.json`.

**Step 2: what the code adds.** The developer passed a short `allowedTools` list and assumed it was the complete set of approvals. It is not. Permission rules given in `allowedTools` or in the `settings` option join the rules found in those files, so an allow rule in the user file is still active. Overriding is how most single values work, where Claude Code takes the value in `settings` ahead of the files, but permission rules accumulate.

**Step 3: what skips the callback.** A call approved by an `allowedTools` entry or by a settings allow rule runs without `canUseTool` being called. The same holds for calls that the permission mode approves. This job runs in `acceptEdits` mode, so its file edits never appeared in the log.

**Step 4: the changes.** To keep user and local rules out of the job, load only project settings:

```typescript
import { query } from "@anthropic-ai/claude-agent-sdk";

const result = query({
  prompt: "Run CI checks",
  options: { settingSources: ["project"] }
});
```

To see the already approved calls, move the logging into a `PreToolUse` hook, which runs for them too.